# How to make Claude answer @claude comments on GitHub

These steps set up the Claude Code GitHub Action so that Claude Code responds to mentions in issue and pull request comments. You need admin access to the repository, the Claude GitHub App installed, and an `ANTHROPIC_API_KEY` secret holding a Claude API key.

**1. Add the workflow to `.github/workflows/`.**

```yaml
name: Claude Code
on:
  issue_comment:
    types: [created]
  pull_request_review_comment:
    types: [created]
jobs:
  claude:
    if: contains(github.event.comment.body, '@claude')
    runs-on: ubuntu-latest
    permissions:
      contents: write
      pull-requests: write
      issues: write
      id-token: write
      actions: read
    steps:
      - uses: actions/checkout@v6
        with:
          fetch-depth: 1
      - uses: anthropics/claude-code-action@v1
        with:
          anthropic_api_key: ${{ secrets.ANTHROPIC_API_KEY }}
```

Keep `id-token: write`, because the Action's default GitHub App authentication needs it. The `actions: read` line lets Claude see CI results on pull requests, and the checkout step supplies the local copy of the repository that Claude works in.

**2. Swap the credential if you use a Claude subscription.** On Pro, Max, Ultra, Team, or Enterprise plans, you can run `claude setup-token` locally, store the result as the `CLAUDE_CODE_OAUTH_TOKEN` secret, and put this line where `anthropic_api_key` was:

```yaml
claude_code_oauth_token: ${{ secrets.CLAUDE_CODE_OAUTH_TOKEN }}
```

**3. Write a comment with a request.** You can ask for a feature, an answer, or a fix:

```text
@claude implement this feature based on the issue description
@claude how should I implement user authentication for this endpoint?
@claude fix the TypeError in the user dashboard component
```

**4. Watch the thread.** With no `prompt` input, the Action is in interactive mode: Claude waits for the trigger phrase, then posts one comment on the same issue or pull request and updates it with progress and results.